**Last safe moment to rescue session files in a restore runbook**

*I'm writing our runbook for restoring a self-hosted Claude Managed Agents database. Some sessions started after the backup was taken. At what point do their files disappear?*

They disappear when you start the sandboxes. That step permanently deletes the `/workspace` files of every session created since the backup, and turning idle cleanup off beforehand does not prevent it. Put the copy step ahead of the sandbox start: save each at-risk session's `/workspace` contents to its own `.tar` file, then confirm with `tar -tf` that the archive lists what you expect. An agent wrote those files, so treat them as untrusted. Unpack them in an empty directory and don't run `git` there, even through an editor or shell prompt.